`go get` with the path `github.com/anthropics/anthropic-sdk-go/v2` installs the Anthropic Go SDK, through which Go programs use Claude Managed Agents.

```bash
go get github.com/anthropics/anthropic-sdk-go/v2
```

After installation, a program imports `context` and the SDK's main package. The `option` subpackage is needed only if the program sets client options, such as `option.WithAPIKey`.

```go
import (
    "context"

    "github.com/anthropics/anthropic-sdk-go/v2"
    "github.com/anthropics/anthropic-sdk-go/v2/option"
)
```